**Q: I figured the RAG part of the Claude Academy Google Cloud course would just be embeddings. Does it touch keyword-style search or reranking at all?**

Embeddings are only one lesson. The "Retrieval Augmented Generation" (RAG) module of "Claude on Google Cloud" starts with an introduction, text chunking strategies and text embeddings, then teaches "The full RAG flow" and "Implementing the RAG flow". After that it covers "BM25 lexical search", "A Multi-index RAG pipeline", "Reranking results" and "Contextual retrieval". Lexical search and reranking therefore each have a dedicated lesson. The module is the fifth in the course and ends with the "Quiz on Retrieval Augmented Generation".